**Is Fundraise Up for Organizations meant for big-picture summaries or for looking up individual gifts?**

Both, as Fundraise Up presents it on the Claude marketplace listing. The company says you can "get a quick fundraising pulse check or dig into the details," and it describes a range of uses that runs from a leadership briefing to a closer look at a single donation. The way of working it suggests is conversational: start with a question and build from there. A user might open with a broad question about recent giving and then follow up on one donation.